**Q: Quick compatibility check for async tools on the Claude Messages API: changing tools mid-conversation, message threads, server-side fallback, inference hooks. Which can I use?**

Each has a different level of support:

* **Mid-conversation tool changes** are supported, with rules for a tool that you add or withdraw.
* **Message threads** are supported with limits. A thread is short-lived, so a call that runs for minutes can outlive it, and the request carrying its late result then returns a 404 error.
* **Server-side fallback** is supported with limits.
* **Inference hooks** are available only to Claude Enterprise organizations.

For threads, declare the wait tool on the create request that starts the thread, because later continue requests can't send `tools`.